**When a SaaS term is one the team will never accept**

Some findings in a subscription contract match positions a legal team has marked "never accept" or listed as escalation triggers. In Anthropic's claude-for-legal repository, those lists live in `~/.claude/plugins/config/claude-for-legal/commercial-legal/CLAUDE.md`, the commercial-legal plugin's playbook file. Under the saas-msa-review skill, a SaaS-specific check that lands on either list is handed off for routing. The skill that does the routing is called escalation-flagger.